**Q: Do I need to run a whole memory import again just to get one more fact into Claude's memory?**

No, you can add specific information directly. In Claude's new memory experience there are two ways. The first is through settings: go to **Settings > Your Claude** and select "Manage" next to **Your memory**, or go to **Settings > Memory** in the older Settings layout, then enter the information in the "Tell Claude what to change or remove" box. The second is to ask Claude in chat. Either route is useful after an import, since Claude's memory focuses on work-related topics and may not retain imported personal details unrelated to work.